**Hi all, I'm trying to check whether an accepted library plugin was made required or just available, and for which groups. Does the Compliance API record that anywhere?**

It does, on the `org_library_submission_resolved` activity returned by `GET /v1/compliance/activities`. The `installation_preference` field holds the preference the submission was accepted with: "available", "auto_install" or "required". Expect it to be unset on a denial, and also when an update to an existing organization library entry was accepted without one. The companion array `installation_preference_group_ids` lists the groups chosen to receive the entry at that preference. It is empty on a denial and when no groups were chosen. When the record's `audience` is "groups", those listed groups are also the only members who can see the entry.